**`fileSuggestion`**

`fileSuggestion` is a Claude Code setting that supplies `@` file autocomplete from your own command. Its scope is `Any file`, which covers user, project, local, and managed settings. Note that the `disableAllHooks` setting turns off a custom `@` file suggestion command, along with hooks and a custom status line.